A platform engineer named Fatima planned a cron job to re-register her agent's callback URL every so often and a separate script to notice when deliveries stop arriving. Under the non-normative client SDK guidance for the MCP Events extension (SEP-3415, created 2026-10-05), webhook mode already covers both jobs.

The client SDK runs a background refresh loop that calls `events/subscribe` again before `refreshBefore`, a value returned by the server. When the server has granted a no-expiry subscription, the loop slows to an occasional health-check cadence. On every refresh the SDK inspects `deliveryStatus` to detect delivery failures. Cleanup is handled as well: when Fatima's code cancels the subscription, the SDK calls `events/unsubscribe` so the server removes it eagerly. In the illustrative Python SDK that is one line:

```python
await sub.cancel()
```